A radio station's Ruby scheduler hands tomorrow's playlist to an agent and hangs up at the first pause in activity. On some nights it leaves behind an agent that was only waiting for a yes or no.

In Claude Managed Agents, that pause arrives as a `session.status_idle` event, and it does not prove that the job is over. The event carries a stop reason. When `event.stop_reason.type` is `:requires_action`, the session is waiting on the client, so the stream has to stay open. Any other stop reason lets the loop exit. With the Anthropic Ruby SDK, whose Managed Agents calls sit under `client.beta`, one line makes the distinction:

```ruby
stream = client.beta.sessions.events.stream_events(session.id)

stream.each do |event|
  case event.type
  in :"session.status_idle"
    break unless event.stop_reason.type == :requires_action
  else
    # other branches, including answers to paused tool calls
  end
end
```

The scheduler then remains connected long enough to answer the waiting call.